A developer maintains a homework-help app whose requests give Claude a fixed number of tokens to reason with before answering. The team is about to sign with a cloud provider and assumes the code will run on any model, anywhere.

That setting is extended thinking: `thinking.type: "enabled"` with `budget_tokens`, sent through the Messages API. Only select Claude models support it, and on each one its status is either available or deprecated. On the Claude API, Claude Haiku 4.5 has it available, while Claude Sonnet 4.6 has it deprecated. Claude 4.7 and later models reject such requests with a 400 error.

Platform matters too. Microsoft Foundry hosted on Azure offers extended thinking on Claude Haiku 4.5 alone, whereas Claude Platform on AWS also offers Claude Opus 4.5. The team should check the model and platform as a pair before committing.